Working on a PDF in Anthropic's pdf-viewer plugin involves three jobs, each with its own tool. Finding out which local PDFs are available and which local directories are allowed is handled by `list_pdfs`, called with no arguments. Putting a document into the interactive viewer is handled by `display_pdf`. Everything that comes afterward goes through `interact`. These three tools are the ones described in the plugin's view-pdf skill.